A team's chats, projects, and files in Claude can be protected with a key that the organization itself controls. The organization sets up that encryption key with its own cloud provider and has Anthropic use it for this content. On the Claude Enterprise plan, where it is one of the included security features, this arrangement is called customer-managed encryption keys.